# Choosing filters when listing connector requesters

List Connector Request Requesters (`GET /v1/organizations/connector_requests/{directory_connector_id}/requesters`) returns one entry per request for a single directory connector. It is a Claude API endpoint in the beta Connectors API, available to Claude Enterprise organizations only; Claude Platform (Claude Console) organizations and organizations with HIPAA readiness enabled are excluded. Three query parameters narrow the list.

| Question | Parameter | Values |
|---|---|---|
| Who is still waiting? | `status[]` | `pending` |
| Whose requests were accepted or refused? | `status[]` | `approved` or `denied` |
| What did particular members ask? | `actor_ids[]` | User IDs prefixed `user_`, at most 100 |
| Which members did one decision answer? | `resolution_ids[]` | IDs prefixed `rsln_`, at most 100 |

**Choose `status[]` for the state of a request.** A request is `pending` until decided, and its `resolved_at` time is null during that period. Omit the parameter to receive all three statuses.

**Choose `actor_ids[]` to follow people.** Expect more entries than members in some cases, because someone who asked again after a decision has an entry for each request. Requests from people who are no longer members do not appear, and the endpoint returns `404` if no current member has asked for the connector.

**Choose `resolution_ids[]` to follow a decision.** A `resolution_id` identifies the decision that answered a request, and every entry that the decision answered carries the same value.

**Read `resolved_by` to learn who decided.** This is a field in each entry. It holds either an organization member, given by identity only (user ID, name and email address), or the Admin API key that acted, given by its ID. Both `resolved_by` and `resolution_id` are null in the same cases as the matching fields on a Connector Request.